**What is a "service account" in the Claude API?**

*A coworker mentioned that our Claude API organization has a service account called `ci-deploy-bot`. Is that somebody's user login with a funny name?*

It isn't a person. In the Claude API, a service account is a named non-human identity within your organization, and `ci-deploy-bot` is the name that one was given. Each service account also has an ID beginning with `svac_`. To see its details, call the Get Service Account endpoint, `GET /v1/organizations/service_accounts/{service_account_id}`, which returns a `ServiceAccount` object. The request needs an OAuth access token with the `org:admin` scope, obtained from `ant auth login --scope org:admin` or a workload identity federation rule. Admin API keys won't work for it.